A single label reveals whether zero data retention has landed in the organization just created for staff use of Claude under the Enterprise Frontier Safeguards (EFS) beta. **Legacy ZDR** (Legacy zero data retention) means it's on, while **Anthropic managed** means it isn't yet. The label sits under **Policy for new workspaces** on the Data retention page of the Claude Console (https://platform.claude.com/data-controls/retention); view it with the internal organization selected and the page freshly reloaded. When it never turns on, the Anthropic account team is the one to contact.